**Bundle object in the List Bundles example response**

The Bundle object in the example 200 response of List Bundles, the beta Claude API method for Claude Tag at `GET /v1/organizations/claude_tag/bundles`, has seven fields: `id`, `created_at`, `description`, `display_name`, `instructions`, `type` and `updated_at`. Its `type` is `"bundle"`, and both timestamps are written like `2019-12-27T18:11:19.117Z`.

```json
{
  "id": "id",
  "created_at": "2019-12-27T18:11:19.117Z",
  "description": "description",
  "display_name": "display_name",
  "instructions": "instructions",
  "type": "bundle",
  "updated_at": "2019-12-27T18:11:19.117Z"
}
```